**Decision guide: which computer-use starting point fits**

The README of the computer-use-best-practices quickstart, in Anthropic's anthropics/claude-quickstarts repository on GitHub, describes what the project is for and names alternatives for other needs.

*If the goal is to study how a computer-use agent is built and then adapt it:* the quickstart itself, "Computer and Browser Use with Claude", fits. It is an instructional reference implementation whose code is there to be read, understood and changed. Someone who wants a library to import or a production-ready SDK is looking for something that it does not claim to be.

*If the agent would run outside a virtual machine:* the README strongly discourages this. The agent has full control of the mouse, keyboard and screen. Nothing stops it from taking screenshots that contain sensitive information and uploading them to the API, from deleting or overwriting important data, or from opening and operating any application on the machine.

*If built-in safeguards matter:* people who want computer-use functionality with safeguards and user-in-the-loop controls, rather than a teaching scaffold, are directed to Cowork at https://claude.ai/downloads.

*If a minimal containerized starting point is wanted:* the quickstart is macOS-only, so the README points to two other projects in the same repository.

| Project | Built on | Scope |
|---|---|---|
| Computer Use Demo | Docker and X11 | An X11 desktop |
| Browser Use Demo | Docker and Playwright | Browser only |